Every browser action that Claude requests through the browser use tool gets its own reply in your next Messages API request. The replies travel in a `user` message, and all of them repeat the `toolset_name` from the call. One reply has this outline:

```json
{
  "type": "tool_result",
  "tool_use_id": "toolu_...",
  "toolset_name": "browser",
  "content": [...]
}
```

The code in your application that drives the browser and generates these results is known as the executor.